The heatmap pattern in the data-visualization skill, part of Anthropic's Data Analyst plugin (repository anthropics/knowledge-work-plugins), works in two steps. It first pivots a pandas DataFrame so that `row_dim` values become rows and `col_dim` values become columns, summing `metric` in each cell. Seaborn then draws that table on a 10×8 figure, with annotated cells, the `YlOrRd` colormap and a color bar labeled "Metric Value".

```python
import matplotlib.pyplot as plt
import seaborn as sns

fig, ax = plt.subplots(figsize=(10, 8))

pivot = df.pivot_table(index='row_dim', columns='col_dim', values='metric', aggfunc='sum')

sns.heatmap(pivot, annot=True, fmt=',.0f', cmap='YlOrRd',
            linewidths=0.5, ax=ax, cbar_kws={'label': 'Metric Value'})
```